Nobody at a parking-garage operator has yet decided how certificates will be handled for Claude's occupancy-lookup tools, but the signing root has to be generated today. The developer wants a key type that will survive either decision.

For a new certificate authority (CA) on an MCP tunnel in Claude Enterprise, use ECDSA P-384. It satisfies the CA key rule of both certificate options: **Your own CA** takes ECDSA only, with no passphrase, and **Your own server certificate** takes ECDSA or RSA of 2,048 bits or larger. An RSA root would fit just the second.

P-384 is one of three named curves accepted for an ECDSA CA, alongside P-256 and P-521. An existing ECDSA root on either of those curves meets the curve requirement, while any other curve does not.